**After the one escalation fails**

Anthropic's On-Call Kit escalates an unacknowledged page-severity finding just once, so a team must settle what follows if that escalation also gets no answer. It can knowingly accept that the problem stays "unattended until morning". Alternatively, it can have a message posted to a wider channel, or let the pager's own escalation policy repeat the page. The choice is meant to be a deliberate team decision, and the kit's policy template, ONCALL.md, records it as the terminal step.